Tomasz maintains a billing service alone, with no teammate to look over his changes. After Claude Code finishes a feature, he pastes the diff into a separate window and explains the project all over again, just to get a second pair of eyes.

That workaround is unnecessary, because Claude Code offers a built-in adversarial review step. Claude can spin up a fresh subagent, a separate agent that took no part in building the output, to review the work from a new perspective. The review can cover code or another work product, so a design document Tomasz drafted with Claude qualifies too.

He requests it in plain language, telling Claude Code to use a subagent, naming what to review and what to compare it against. For example: "Use a subagent to review the invoice diff against my plan, and report gaps, not style preferences."